Deleting a transcript is what ends its storage in Claude Managed Agents (beta): sessions are stateful resources, so their transcripts remain until you remove them. As for zero data retention, known as ZDR, Managed Agents is listed as not eligible. One case is carved out of that rule, namely self-hosted Managed Agents running under Legacy ZDR.